Adaptive thinking isn't available on every Claude model. A model whose only thinking mode is extended thinking rejects a Claude API request for adaptive thinking with a 400 `invalid_request_error`:

```text
adaptive thinking is not supported on this model
```

Extended thinking is deprecated, so the lasting fix is a move to a model that has adaptive thinking. Until that move happens, extended thinking can still be used on the current model.